Developers at a travel-booking startup complain that the in-house release plugin for Claude Code now asks permission before using tools that it used to run without asking. The prompts began after the administrator turned on `allowManagedPermissionRulesOnly`.

A plugin's skills and commands can pre-approve tools in their `allowed-tools` frontmatter field. With `allowManagedPermissionRulesOnly` on, developers can get permission prompts for those tools anyway. The administrator can keep the setting and exempt that field for plugins in the company's own marketplace (its plugin catalog) by declaring the marketplace in the managed `extraKnownMarketplaces` setting:

```json
{
  "extraKnownMarketplaces": {
    "your-marketplace": {
      "source": { "source": "github", "repo": "your-org/your-marketplace" }
    }
  }
}
```

The declaration belongs in managed settings, the policy that every machine in the organization reads. If a `strictKnownMarketplaces` allowlist is in place, it must match this source.